**Worked example: pricing two turns of a reasoning agent on Claude Opus 5.5**

A developer is building a trip-planning agent on the Claude API. With thinking and tool use combined, the agent can reason between tool calls and carry its reasoning into the next turn. The developer wants to know what that carried reasoning costs.

Claude Opus 5.5 costs $4 per million input tokens and $20 per million output tokens in USD. On the first turn it receives a 2,000-token prompt, thinks for 3,000 tokens and writes a 500-token answer.

| Part | Tokens | Billed as | USD |
| --- | --- | --- | --- |
| Prompt | 2,000 | Input | $0.008 |
| Thinking | 3,000 | Output | $0.06 |
| Answer | 500 | Output | $0.01 |

These three parts add up to $0.078, and thinking is the largest.

On the second turn, the 3,000 thinking tokens return as input together with the prompt and the answer. That makes 5,500 tokens of history, or $0.022 at the plain input rate, of which $0.012 is earlier thinking. Prompt caching would bill those earlier turns, thinking included, at the cache read rate, provided the thinking settings stay the same so that the cache keeps matching.

The thinking takes up space too, because it counts against the context window.

Two parts of this estimate must be redone for a different model. First, models differ in which earlier thinking blocks they keep in the context, and a block that the API drops is not billed. Second, thinking is set through the `thinking` field, and each model has its own handling of that field's values. The developer should also confirm the display defaults and the limits that come with thinking.